After a merger, a systems analyst must find out which of the combined company's Slack workspaces are ready for Claude, and in particular whether the acquired team's workspace is among them. List Slack Workspaces, a Claude Tag endpoint in Anthropic's beta API, answers both questions:

```
GET /v1/organizations/claude_tag/slack_workspaces
```

It returns the set-up workspaces the organization owns, ordered newest first by `created_at`. To check the one workspace, the analyst passes `slack_workspace_id` with its Slack identifier; `data` holds the workspace if it is set up and is empty if not. One case behaves differently: a workspace belonging to a Slack Enterprise Grid that the organization has connected returns 404 until it is set up.